**Q: I figured Claude skills could only repeat things I already know how to do. Is that the limit? I'd love some ideas.**

The range is wider. Claude skills, playbooks that teach Claude a workflow, can capture how your organization works, enable specialized expertise you don't personally have, or work together to handle complex workflows. Some you could build:

- CRM automation: creates contacts and updates opportunities
- Legal contract review: identifies risky clauses
- Sprint planning: calculates team velocity and allocates capacity
- SEO content: optimizes while maintaining brand voice
- Music composition: creates original tracks
- Report automation: gathers monthly data and formats it in a template
- Skill reviewer: evaluates another skill's effectiveness and suggests improvements to its instructions